Only the two newest turns are written to the prompt cache on each follow-up request in this Claude conversation. The opening request, which closes with the second user message, stores everything. The next one closes with the third user message: it reads from the system prompt through the second user message, then stores the second assistant reply and third user message. The request after that reads through the third user message and stores the third assistant reply and fourth user message. This pattern comes from automatic caching, a top-level `cache_control` field in the Messages API.